Tool use with streaming was one of the developer features Anthropic built in when tool use, Claude's ability to interact with external tools and APIs, became generally available for the Claude 3 models on May 30, 2024. According to Anthropic, it reduces wait times and enables real-time responses in applications like customer support chatbots, which makes conversations smoother and more natural.